**Marked a value sensitive, so it's out of Terraform state now, right?**

*Using the Anthropic Terraform provider. The plan no longer prints it.*

No, it is still in state. In a configuration for the Anthropic Terraform provider (in beta), marking a value as sensitive affects what plan output shows: the value is hidden there. Terraform continues to store it in state, which holds configured values in plain text, so anyone who can read the state can read the value. The values that stay out of both state and plans are those passed to write-only arguments. The provider uses these for vault credential secrets, such as `token_wo` and `secret_value_wo` on `anthropic_beta_vault_credential`, and for a deployment's GitHub repository token.